"Core value over feature chasing" is one of four listed learning topics in the on-demand webinar "How Anthropic and Asana transform work at scale with AI agents." Under this heading the webinar makes the case that focusing on the value of the core use case beats "AI for AI's sake." The position is the webinar's own, and the session features Tony Chang of Asana and Janak Sevak of Anthropic.